**Getting both cloud and local execution in Claude Code**

Some work belongs mostly in the cloud but occasionally needs the machine on your desk. Claude Code cloud sessions execute on cloud infrastructure and Remote Control executes on your computer, and you don't always have to pick only one of them. There is an arrangement in which threads run in the cloud, and Remote Control runs a thread on your own computer if you request one there. That combination is a Claude Code project.